On the edge of Claude's side panel that borders the conversation, Claude reports an inset to the MCP App view shown there. A developer who places buttons or other controls in a view (a rendered instance of the app's UI) should position them within the insets that Claude reports. The name for these values is `safeAreaInsets`. The side panel appears on the web and in Claude Desktop, where the organization and the conversation have it.